Recording an embedded Zoom meeting to the cloud takes a matched pair of calls in Component View (`ZoomMtgEmbedded`): `await client.startCloudRecording()` to begin and `await client.stopCloudRecording()` to finish. Sharing a screen follows the same shape with `await client.startShareScreen()` and `await client.stopShareScreen()`. Giving a user a different name needs one call, `client.rename`. The Component View skill of the Zoom plugin in anthropics/knowledge-work-plugins lists these among its common methods.

```javascript
// Start recording (cloud)
await client.startCloudRecording();

// Rename user
await client.rename(userId, 'New Name');
```